**Why per-group plugin totals can exceed the organization total**

Per-group plugin figures from the Claude API may add up to more than the organization's overall number. The cause is overlap between rows: a member who held two RBAC groups at some point in the same UTC day is counted under both of them. Such rows do not divide users into exclusive sets. This happens when `GET /v1/organizations/analytics/plugins` (Get Plugin Usage) is called with `group_by[]=rbac_group_id`.